The overnight account sweep is a Claude Cowork workflow run by Anthropic's business development team. It runs overnight across every account and checks for warm signals, which include hiring intent and funding news. The aim is that business development representatives (BDRs) begin the day already knowing where to focus. Anthropic shows the sweep in its webinar "Claude for Business Development Representatives".